An assistant for amateur boat restorers attaches everything to every Claude API request: a long materials handbook, dozens of tool definitions and full-resolution hull photos. A question about sanding a single plank carries all of it.

The way to lower input tokens is progressive disclosure: send the model what the task needs and let it fetch the rest. For this app, the handbook moves behind a tool or skill so that sections are retrieved on demand. Rarely used tools get `defer_loading` with tool search, which pays once schemas run past roughly 10K tokens. Photos are downscaled first, because image cost scales with resolution; 1280×720 caps an image near 1,200 tokens under the current formula. Each technique has a condition for skipping it. The handbook, for example, stays in the cached prefix if most calls consult most of it anyway.